"The blacksmith never hands over the reward," a playtester reports to her friend, who designed the quest in RPG Maker MZ. The quest starts in one village, passes through a cave and ends in a castle, so the cause could be anywhere along the way. The designer needs to follow one thread across the entire game.

RPG Maker Helper by oasis-b, a plugin in the Claude marketplace, has a command built for that:

```
/trace
```

The `/trace` command traces a switch, variable, item or quest through the whole RPG Maker game and finds why something does not happen. The designer can trace the quest itself, or the reward item, or a switch or variable the quest relies on, since all four kinds are covered. RPG Maker Helper explains things in the words of the editor and is read only, which leaves the actual correction to the designer.